# Code review: params for an MCP `sampling/createMessage` call

The change under review has a Model Context Protocol (MCP) server, written against protocol version 2026-07-28, ask its client to sample an LLM. It sends these `CreateMessageRequestParams`:

```json
{
  "messages": [
    {
      "role": "user",
      "content": { "type": "text", "text": "What is the capital of France?" }
    }
  ],
  "includeContext": "allServers"
}
```

**Blocking: `maxTokens` is missing.** Two fields are required: `messages`, an array of `SamplingMessage`, and `maxTokens`, a number. The rest are optional: `modelPreferences`, `systemPrompt`, `includeContext`, `temperature` (a number), `stopSequences` (an array of strings), `metadata`, `tools` and `toolChoice`. The purpose of `maxTokens` is to cap the tokens sampled and so prevent runaway completions. Treat it as a requested ceiling, because the client MAY sample fewer tokens.

**Please change: `"allServers"` is deprecated.** `includeContext` asks the client to attach context from one or more MCP servers, the caller among them, to the prompt. Its values are `"none"` (the default), `"thisServer"` and `"allServers"`. SEP-2596 deprecated the last two as of protocol version 2025-11-25, and they will be removed no later than the Sampling feature itself (SEP-2577). A server SHOULD drop the field or send `"none"`, and SHOULD use a deprecated value only when the client declares `ClientCapabilities.sampling.context`. This change never checks that capability. The client MAY also ignore the `includeContext` request altogether.

Suggested params:

```json
{
  "messages": [
    {
      "role": "user",
      "content": { "type": "text", "text": "What is the capital of France?" }
    }
  ],
  "maxTokens": 100
}
```

**For the author's awareness:** sampling as a whole is deprecated as of 2026-07-28 (SEP-2577) and stays in the specification for at least twelve months.